Searching the setup checklist for a step that mints a per-session token turns up nothing, and that is expected with self-hosted Claude Managed Agents. Each claimed work item already carries one from Anthropic, which an in-process worker collects without help. Your part is containment: let it enter only that session's sandbox, and avoid baking it into an image, writing it to a shared volume or logging it. The token is the work-item `secret`, or `ANTHROPIC_WORK_SECRET`.